**Rubric bug discovered after the baseline finished**

*Our judge's rubric penalizes correct answers. I assume the baseline is garbage now and we have to pay to generate all the Claude outputs again?*

The model does not need to be re-run. Fix the rubric, then re-grade the baseline in place by re-running the judge on the stored transcripts. A wrong ground-truth value is handled the same way: correct it and re-grade. This works because each eval run in the `/claude-api hillclimb` workflow captures the full transcript for every case, and those outputs are still there to be scored. Finish the re-grade before round 1, so that the loop does not spend its rounds chasing a fix for a measurement error.